Five uses are typical of the Usage and Cost API, the legacy reporting API for Claude Console organizations. It supplies precise token counts and usage patterns, so tracking does not depend solely on counting tokens in responses. Finance and accounting teams use it to reconcile internal records with Anthropic billing. Product teams monitor performance, measure whether changes helped, and set up alerting. It supports rate limit optimization, such as tuning prompt caching or specific prompts to use allocated capacity efficiently. It also allows deeper analysis than the Claude Console offers.